Five minutes (300000 ms) of silence from a network MCP server, or thirty minutes (1800000 ms) from a stdio MCP server, makes Claude Code abort a tool call by default. Stdio servers have been included since v2.1.203, while IDE and SDK in-process servers are left out. To change both defaults, set `CLAUDE_CODE_MCP_TOOL_IDLE_TIMEOUT`, supported from v2.1.187. The chosen number has a floor and a ceiling: a setting such as 500 becomes one second, and the effective `MCP_TOOL_TIMEOUT` caps it from above. Zero is special and turns the idle check off.

```json
{
  "env": {
    "CLAUDE_CODE_MCP_TOOL_IDLE_TIMEOUT": "900000"
  }
}
```